**Q: My numbers are solid, but I worry that my write-up oversells them. How does the validate-data skill in Anthropic's Data Analyst plugin judge the story that I tell?**

A: One step of its workflow, "Evaluate Narrative and Conclusions," is devoted to that. The skill has Claude review five points: whether conclusions are supported by the data shown, whether alternative explanations are acknowledged, whether uncertainty is communicated appropriately, whether recommendations follow logically from the findings, and whether the level of confidence matches the strength of evidence. Overselling is addressed most directly by the last point, since a write-up that sounds more certain than its evidence allows does not meet it.